Four read-only nested attributes, `all`, `except`, `none` and `only`, express which tool results supply fetchable URLs to the web_fetch tool of a Managed Agents agent on Amazon Bedrock. Of these, `all` and `none` have no documented fields of their own. The Anthropic Terraform provider's `anthropic_beta_bedrock_agent` data source uses the same set in two places under `web_fetch.url_sources`: `client_tool_results`, for custom tools, and `server_tool_results`, for the web_search and web_fetch tools.